**Can we pull the text of Claude Tag sessions programmatically? I want to see what was asked and what Claude did in response.**

Yes, under two conditions: your organization must be on the Enterprise plan, and it must have the Compliance API enabled. With both in place, you can list Claude Tag sessions through the Compliance API and read their transcripts.

A transcript includes the text of prompts, Claude's responses, and tool calls with their results, so it covers both the request and the work that followed. The tool calls make transcripts useful when you need to find out whether Claude made a request to a connected service, since the network events export on the Activity page is best effort and can miss requests.